**Is there a dedicated block for passing search hits to Claude, and which fields does it need?**

There is. The beta Claude Messages API (`POST /v1/messages`) defines a search result content block with `type: "search_result"`. It has a `content` array of text blocks, a `source` string and a `title` string. Note that `source` here is a plain string, unlike the `source` object on image and document blocks. A `citations` config and `cache_control`, which creates a cache control breakpoint at the block, are optional.

```json
{
  "type": "search_result",
  "source": "https://example.com/article",
  "title": "Example article",
  "content": [{"type": "text", "text": "Text of the result"}],
  "citations": {"enabled": true}
}
```